**The `marketplace_updated` event**

`marketplace_updated` is the event recorded when the default installation setting of a plugin marketplace changes through the Plugins API, which serves Claude Enterprise organizations. The change is made by setting `default_installation_preference` with `POST /v1/organizations/plugin_marketplaces/{marketplace_id}`. Exactly one such event is recorded for the change. The plugins in the marketplace get no events of their own, and the `updated_at` timestamp of every plugin stays as it was.